Three cloud offerings, Claude Models on Google Cloud (Anthropic managed), Claude Models on Google Cloud (Google managed) and Microsoft Foundry (hosted on Anthropic), use one model list for classifier refusals in the Messages API. A classifier refusal is a response in which a safety check has declined the request. Their list is the same as the Claude API's own: Claude Fable 5.2, 5.1 and 5, Claude Mythos 5.2, 5.1 and 5, Claude Opus 5.6, 5.5 and 5, Claude Sonnet 5.6 and 5.5, and Claude Haiku 5.5. The status is Available.